Two developers at a catering company compare failures from the same Slack configuration tool. One sees `401`, the other `403`, and both plan to ask for a new key. The Claude Tag API (beta, Claude Enterprise organizations only) means different things by these statuses.

A `401` says that the `x-api-key` header is missing or that the API doesn't recognize the key. The fix is to send an Enterprise Admin API key in that header.

A `403` with an error code is an access error, caused by the kind of key, its scopes, or a change that the organization can't make. The code tells which. `api_key_scope_missing` means that the key lacks `read:claude_tag` for a read or `write:claude_tag` for a change. `organization_level_scoped_api_key_required` means that it isn't an Enterprise Admin API key belonging to the organization as a whole, and the primary owner can provide one.